**Q: I'm juggling several live M&A processes and losing track of what's due. Does Anthropic's Investment Banking plugin have something for keeping tabs on a pipeline?**

Yes. The Investment Banking plugin in Anthropic's anthropics/financial-services GitHub repository includes a `/deal-tracker` command, described as "Track and review live deal pipeline." The command file itself is short. It instructs Claude to load the `deal-tracker` skill, and that skill is used for three jobs across your live deals: reviewing deal status, updating milestones and managing action items. Other commands in the plugin, such as `/cim [company]` or `/merger-model [deal]`, are listed with a company or deal argument, but `/deal-tracker` has an empty argument hint and is listed with none:

```
/deal-tracker
```